Rockhopper MCP has six account-linking tools, split evenly between two providers. For Microsoft there are `connect_microsoft`, `microsoft_link_status` and `disconnect_microsoft`. For Google there are `connect_google`, `google_link_status` and `disconnect_google`. The Claude marketplace listing for Rockhopper shows them in its tool list and notes that enrolled files come from Microsoft OneDrive, SharePoint or Google Drive.